A dental-lab company summarizes patient case notes with Claude and has signed a Business Associate Agreement (BAA) with Anthropic. Its developer reasons that the signed agreement should make the company eligible for the safeguards that a vendor asked it to apply for, and that moving to a cloud provider is the fallback.

Neither idea works for Enterprise Frontier Safeguards (EFS), which is in beta. An organization with HIPAA readiness turned on can't get EFS. On Claude Platform, accepting the terms gives EFS access only to organizations that don't process protected health information (PHI), and a BAA with Anthropic doesn't change that.

The fallback is closed as well. With a BAA, EFS is not currently available on Claude Models on Google Cloud (Google managed) or on Amazon Bedrock. An organization that processes those notes as PHI doesn't get EFS by accepting the terms.